**Q: I just found async tools in the Claude Messages API and I'm tempted to use them for every tool I have, including a lookup that takes about two seconds. Good idea?**

Not for that lookup. Async tools, where you answer a call with a `status: "running"` result and deliver the outcome later, are intended for custom tools that take minutes. A test run, a build, or a job on another system are typical cases. When a tool returns in seconds, an ordinary `tool_result` is simpler, since delivering the result later usually costs another request and another response. Keep normal results for your quick lookup, and use the async pattern for the tools whose run time is measured in minutes.